Furnishing a first apartment takes a college graduate a long back-and-forth: first cookware, then a lamp, then towels once he remembers them. He wants those picks gathered as he goes, and later he wants to know where his purchases are. The Shopping by Supraise plugin for Claude lets him build a cart over the course of a conversation, adding items as they come up. It also lets him track orders. Both features need a Supraise account. The plugin's tools include `create_cart`, `get_cart` and `update_cart` for carts and `search_orders` for orders. When the cart is ready, he still reviews and pays on supraise.com, since nothing is bought inside Claude.